A developer who has seen a 400 from Claude Opus 5.6 when requiring a tool call might conclude that the Claude API dropped the ability altogether. It did not, because the rejection belongs to particular models. On Claude Opus 5 or Claude Fable 5, a request can still insist on a named tool:

```json
{"type": "tool", "name": "search_database"}
```

That object is a `tool_choice` value of type `tool`. The same two models also accept type `any`, which requires at least one tool without naming it.